**Producing the file that `kubectl apply` or Kustomize deploys for an MCP tunnel**

Teams that deploy a Claude Enterprise MCP tunnel with `kubectl apply -f rendered.yaml`, or through Kustomize, still make their edits in `values.yaml`. The edited values then have to be turned into rendered output, using the verified chart version and digest. Working in the folder where `values.yaml` lives, and assuming the install is named `mcp-tunnel`, that rendering is done by `helm template`:

```bash
helm template mcp-tunnel \
  oci://us-docker.pkg.dev/anthropic-public-registry/charts/tunnel:<chart-version>@<chart-digest> \
  -n mcp-tunnel \
  -f values.yaml > rendered.yaml
```